**Q: How did Anthropic pitch Claude Sonnet 4.5 when it launched context management, and what sort of big jobs did it have in mind?**

In the September 29, 2025 announcement, Anthropic called Claude Sonnet 4.5 "the best model in the world for building agents." That ranking was Anthropic's own claim at that date.

The context management features were context editing, which clears stale tool calls and results from the context window, and the memory tool, which keeps information in files outside it. Anthropic said they open new possibilities for long-running agents and gave three examples: processing entire codebases, analyzing hundreds of documents, or maintaining extensive tool interaction histories.